**Design note: public keys and token expiry for self-hosted Claude Managed Agents**

With agent identity on, a self-hosted Claude Managed Agents server signs agent tokens with a private key, and the public keys are published as a key set on your web host. Three settings shape what receivers of those tokens see when the signing key changes.

*Contents of the key set.* `agent_identity.published_key_files` (`CMA_AGENT_IDENTITY__PUBLISHED_KEY_FILES`) takes the paths of additional PEM public keys, and it is the setting to use during key rotation. A listed key is only published, and listing it never causes the server to sign with it. Editing the list changes nothing on the web host until you pass the list to `export-issuer` and publish the resulting files again.

*Location of the key set.* The issuer's discovery document tells receivers where the keys are. That address is `agent_identity.jwks_uri`, which defaults to `<issuer>/.well-known/jwks.json`. For the issuer `https://agents.example.com`, the default is `https://agents.example.com/.well-known/jwks.json`. Leave it unset unless the key set is hosted outside the issuer URL. When you do set it, `export-issuer` needs the value as well. Every URL that serves your keys must receive the updated key set after each key change.

*Tokens already issued.* `agent_identity.token_lifetime` (`CMA_AGENT_IDENTITY__TOKEN_LIFETIME`) is the gap between a token's `iat` and `exp` claims. It defaults to `5m`, can't exceed `15m`, and can't be lower than `limits.mcp_call_timeout` plus `1m`. Once sent, a token is valid until its `exp`, so shortening the lifetime has no effect on tokens that have already left the server.

A rotation therefore touches two places that are updated separately: the server's YAML settings file, and the files exported to the web host.